**I'd assumed anything ZDR eligible is automatically fine under HIPAA readiness too. Counterexamples?**

There are several on the Claude API's `/v1/messages` endpoint. Each of these is eligible for zero data retention (Legacy ZDR and Enterprise Frontier Safeguards ZDR, in beta) but not for HIPAA readiness:

- **Async tools** (the wait tool or `status: "running"` tool results). The ZDR rating holds without a message thread; on a thread, which isn't ZDR eligible, the thread's retention applies.
- **Context editing** (`context_management`), which applies tool use clearing and thinking clearing in real time.
- **OpenTelemetry export.** Spans have the same ZDR eligibility as the feature that produces them, and HIPAA organizations can export metadata.

Protected health information should not be sent through a feature outside HIPAA readiness, even if the request succeeds.